**Seed-managed marketplaces in Claude Code**

Claude Code installs plugins from marketplaces, which are catalogs of plugins. A user can register a marketplace inside a session with `/plugin marketplace add`. An operator can also supply one ahead of time by pre-populating it through `CLAUDE_CODE_PLUGIN_SEED_DIR`. The term for a marketplace that arrived by this second route is *seed-managed*.

The defining property of a seed-managed marketplace is that it is read-only from Claude Code's point of view. This property explains how the two kinds of marketplace update behave.

The first kind targets a single marketplace: `claude plugin marketplace update <name>`. When the name belongs to a seed-managed marketplace, the command asks Claude Code to change something it treats as read-only, and Claude Code refuses to perform the update.

The second kind is a bulk `marketplace update`, which covers marketplaces together. Here Claude Code passes over any marketplace that is seed-managed and goes on to update the others. A seeded marketplace therefore doesn't prevent the rest from being updated.

Consider a setup with three marketplaces, where an operator seeded one through `CLAUDE_CODE_PLUGIN_SEED_DIR` and a user added the other two. A bulk update updates the two that the user added and skips the seeded one, whose content stays as it was. Naming the seeded marketplace in an update command produces a failure instead of a skip.